Delivering both past and live session events to the browser is solved in Deal Desk, Anthropic's Claude Managed Agents workshop app, with four ordered steps. The handler opens the live stream with `.stream()` before anything else, fills in earlier events from `client.beta.sessions.events.list()`, writes `READY`, and then follows the tail. Duplicates and the SSE protocol are left to `lib/sse.ts`. Sub-agent thread tabs appear once this works, and their streams in `stream/[id]/thread/[threadId]` follow an identical pattern. The chat panel's `EventSource` connects to this handler, which is TODO 5 in `app/api/stream/[id]/route.ts`.